The formatting standards of the pitch-deck skill in Anthropic's Pitch Agent plugin mark one table rule as critical: "Tables must be actual table objects, NOT text with tab spacing." The stated reason is that text with tabs will never align properly and looks unprofessional. XML implementation patterns for tables are kept in a companion file of the same skill, `xml-reference.md`.